**`events.stream` and `events.list` in Claude Managed Agents**

`client.beta.sessions.events.stream` and `client.beta.sessions.events.list` are two Python SDK methods for following a Claude Managed Agents session, which is one run of an agent that produces events. The `stream` method opens a server-sent events connection and fits tasks where you want live progress and the agent will work for more than a few seconds. The `list` method fetches the events when called, so calling it repeatedly accomplishes the same job. Polling suits shorter tasks, and production code where a long-lived HTTP connection is unwanted.

```python
# streaming
with client.beta.sessions.events.stream(session.id) as stream:
    ...

# polling
events = client.beta.sessions.events.list(session.id).data
```